**What changed with Claude Tag in Slack in mid-August 2026?**

On August 13, 2026, Anthropic's Claude changelog announced a beta update to Claude Tag, which responds to messages in Slack channels. With the update, Claude Tag reads the whole channel before it decides whether to jump in and reply. The changelog entry is titled "Claude Tag now replies with the channel's context in mind." It lists Slack as the surface where the change applies and names two account types, Team and Enterprise. The entry carries a Beta label.